**Which OAuth flows does signing in with Claude advertise? I'm checking whether my client's settings match.**

The discovery document for signing in with Claude (beta) lists a short set of options:

| Field | Value |
| --- | --- |
| `response_types_supported` | `code` |
| `response_modes_supported` | `query` |
| `grant_types_supported` | `authorization_code`, `refresh_token` |
| `code_challenge_methods_supported` | `S256` |
| `authorization_response_iss_parameter_supported` | `true` |

Configure your client for the `code` response type and the `query` response mode, since each is the only value listed in its field. Two grants appear: `authorization_code` and `refresh_token`. For the code challenge, `S256` is the sole method offered. The final row, set to `true`, says that the `iss` parameter in authorization responses is supported.